**My workstation's Claude Code session is running Remote Control. Why doesn't it show up in `/list-agents` on my laptop?**

Both ends have to be connected. For cross-session messaging, a session on another of your machines appears in the list only when two things are true: that session runs with Remote Control, and the session you're typing in is connected to Remote Control too. Your workstation meets the first condition, so check the laptop session. Cloud sessions follow a related rule: one appears only while your current session is connected to Remote Control. Connecting requires a claude.ai sign-in as the current session's active authentication, plus the other Remote Control requirements.